**Adding a remote or changing Git config while Claude Code sandboxes commands**

Adding a remote with `git remote add` or setting a value with `git config` is work for a terminal outside Claude Code when Bash sandboxing is on. Both commands write to `.git/config`, which is one of the sandbox's protected paths. If Claude attempts either of them as a sandboxed command, Git fails and reports `could not lock config file .git/config`.